Victor, a finance partner to the legal team, has a list of matters that are over budget. On the last call the firm's partner asked what caused each overage, and Victor had only numbers and no notes.

Two parts of the suggested Claude Cowork outside counsel review prompt address this. The first asks Claude to "list every matter drifting against its budget with the variance and driver." The variance is how far the matter has drifted; the driver is why, so each row names the activity that pushed it over. The second is the closing instruction, "draft the talking points for the relationship-partner conversation." Ending with that deliverable turns the analysis into the prep Victor would otherwise write himself, so the conversation starts from substance.